**Swapped the model ID to `claude-opus-5-6` and now I get a 403 on Agent Platform. Will retrying clear it?**

Read the error message first. If it includes `requires data sharing`, retrying won't help: Claude Models on Google Cloud (Google managed) returns a 403 for Claude Opus 5.6 requests until data sharing is turned on. Projects approved to use that model with zero data retention are exempt from the check.

Data sharing gives Anthropic access to your prompts to Claude Opus 5.6 and its responses. For that reason, a team that needs zero data retention shouldn't enable it just to get rid of the error. Such a team should leave the setting off and contact its Google Cloud or Anthropic account team.